At a bicycle parts wholesaler, an in-house developer named Jonas has a clumsy routine. He copies each incoming supplier email into a Claude chat window, asks for a summary, and pastes the answer into the company's inventory tool. He wants the inventory tool to talk to Claude by itself.

The Claude Console is the product for this job. It is Anthropic's developer platform, and it provides API keys and access to Claude models for building applications and integrations. Jonas sets up Console access, obtains an API key there, and builds the integration between his inventory tool and the Claude API.

The Console is a separate product from Claude paid plans, so the tool's API usage is billed separately from any chat subscription that he or the company holds. Claude Max, Ultra, and Team plans do include monthly credits for the Claude API.